**Decision guide: what a preserved-thinking result lets you report**

The script `drop_block_probe.py` replays captured Claude API requests to models with preserved thinking (Claude Fable 5.1 and Claude Fable 5.2 among them) and records which `thinking` blocks the API drops because earlier conversation content changed. What you may conclude depends first on how much thinking was replayed. Get that figure ahead of the replay: `--dry-run` prints the number of thinking blocks the probe will send back.

**Thinking replayed on most turns, nothing dropped.** This is the desired outcome, and the only situation in which zero is a valid result.

**No thinking replayed, nothing dropped.** The score looks flawless and carries no information. The probe flags conversations whose maximum replayed-thinking count is zero. Fix the slice.

**Little thinking, and that reflects real production traffic.** Report it as low exposure to the check. It does not clear the harness. To test the harness itself, make a dedicated capture: run tasks that call for reasoning, or increase `output_config.effort` (`"max"` on Claude Fable 5.2), leaving the rest of each request as production builds it.

**Blocks dropped.** Report the fraction of conversations with a first break as the baseline. Then use each conversation's summary: `distinct_dropped_blocks` gives the turns of reasoning lost, the listed patterns describe the mismatches, and `first_break_turn` points toward the code. If you log a digest of the bound parts (`system`, `tools`, and `messages` up to each replayed thinking block), the request at which it changes directly follows the edit.